A build engineer runs her Java project's Gradle build inside a sandbox on a Linux machine and wonders why a Java build tool would need different network treatment from `curl`.

Anthropic Sandbox Runtime (srt), which sends sandboxed traffic through filtering proxies on the host, has to handle JVM-based tools specially on macOS and Linux. The JVM ignores `HTTPS_PROXY` and `NO_PROXY`. It picks its proxy from the `https.proxyHost` system properties, and it has no environment variable for proxy credentials: these can only be supplied through `java.net.Authenticator`. Left alone, tools such as Gradle, Maven and Bazel's gRPC remote cache would either dial the target directly and fail, or reach the proxy without its token and get a 407. srt closes that gap by injecting a small Java agent into each JVM.